# The detail page of a local scheduled task in Claude Code Desktop

A local scheduled task in Claude Code Desktop starts a fresh Claude session on your own machine at a time and frequency you choose. It fires only while the app is open and the computer is awake, and it requires Claude Desktop 1.1.5368 or later. Once a task exists, its detail page is the place to control it.

To reach that page, open the **Code** tab, click **Scheduled** in the sidebar, and click a task in the list. An app that still shows the earlier name labels the sidebar entry **Routines**.

Two controls on the page decide when the task runs. **Run now** launches the task immediately, so you don't have to wait for the next scheduled time. **Status** switches between Active and Paused: Paused stops scheduled runs, and Active resumes them.

**Edit** covers what the task does and where. Through it you change the instructions, the schedule, the folder, or other settings.

Two areas record what has already happened. The history lists every past run, and skipped runs are part of that list. When the entries you want are older than the ones displayed, click **Show more** to load them. The **Always allowed** panel shows the tool approvals saved for this task, such as the ones you granted by selecting "always allow" at a permission prompt, and it lets you revoke them.

The last action on the page is **Delete**, which removes the task.